The Configuration Interaction Audit in the Claude Security plugin for Claude Code tells Claude to pause and ask the user in certain cases. If a combination might be a deliberate escape hatch, such as a test, migration or recovery mode, and nothing documents its joint effect, Claude asks before reporting it as a finding. If the security-relevant option set or a single guard exceeds what is exhaustively enumerable, Claude asks which mechanisms to prioritize, by exposure and never alphabetically.